A requirement that AWS be the only data processor rules out Claude Platform on AWS. Billing and authentication there go through AWS, but Anthropic runs the stack and is the processor of inference inputs and outputs. Developers with that requirement should choose the option where AWS operates the inference stack, which is Claude in Amazon Bedrock (`bedrock-mantle`).